Working in a huge monorepo, a payments engineer finds that Claude Code picks up instruction files written for vendored code and for teams he never works with. He has been renaming them locally and trying not to commit the change.

The setting `claudeMdExcludes` handles this. By default Claude Code loads every `CLAUDE.md` it finds; this key lists the ones to skip when memory loads. It is an array of strings, each a glob pattern or an absolute path, and patterns match against absolute file paths.

```json
{
  "claudeMdExcludes": ["**/vendor/**/CLAUDE.md"]
}
```

Any settings file can hold it, so he might choose `.claude/settings.local.json`. Exclusions cover only user, project and local memory files. A managed policy CLAUDE.md from his organization cannot be excluded.